Installing the Claude Platform CLI from source involves a version requirement and a possible `PATH` edit. The Go toolchain must be version 1.26.11 or newer. The binary is written to `$(go env GOPATH)/bin`, a directory you add to `PATH` only when it isn't listed already. Together, these lines install the CLI, named `ant` and used with Claude Managed Agents (beta), and then extend `PATH`:

```bash
go install github.com/anthropics/anthropic-cli/v2/cmd/ant@latest
export PATH="$PATH:$(go env GOPATH)/bin"
```